# How to review a plan in Claude Code's sidebar

Starting with Claude Code v2.1.346, the `/plan` command can show Claude's plan in a sidebar.

## Check that your session qualifies

The sidebar appears only if both conditions hold:

- The session starts in fullscreen mode.
- The terminal is 110 columns wide or wider.

## Respond to the plan

When the plan is ready, make sure the prompt input is empty, then choose one of these actions.

To carry out the plan, press `Enter`.

To leave a comment on one line first:

1. Press `→`.
2. Move to the line with `↑` and `↓`.
3. Type the comment.
4. Press `Enter`.

## Know what Claude may do while it plans

The sidebar doesn't put the session into plan mode, the permission mode that usually blocks edits through Claude's file tools until you approve them or the plan. In a session that has the sidebar, running `/plan`, or asking in the terminal for a plan or for plan mode, leaves your permission mode as it was. Anything that mode permits remains open to Claude during planning, and that includes edits.

## Switch to plan mode instead

For a single session, start Claude Code with the flag:

```bash
claude --permission-mode plan
```

For all sessions, turn the sidebar off. Open a session that has the sidebar, run `/plugin`, and search the **Built-in** tab for the mod named `cc-plugin-plan`. After you disable it, `/plan` and `Shift+Tab` enter plan mode again.